**Q: So I've got a connector in claude.ai pointing through our MCP tunnel, and the proxy log shows `request completed` with a 307. I figured the proxy would chase the redirect for me. What should I fix?**

Fix the connector URL. The MCP tunnel proxy in Claude Enterprise returns whatever the MCP server sends, unchanged, and that includes redirects. When the status is 301, 302, 307, or 308, put the final path, the one that the server redirects to, directly in the connector URL.

Pay attention to the trailing slash, which counts as part of that final path. If your server redirects `/mcp` to `/mcp/`, for example, the connector URL should end in `/mcp/`.